**Q: We block outbound UDP by default. Does that matter for an MCP tunnel on Claude Platform?**

Yes. The host that runs the tunnel stack needs outbound port 7844 to the tunnel edge over both TCP and UDP, so a blanket UDP block needs an exception. It also needs outbound 443 TCP to `api.anthropic.com`.

While you prepare the machine, check two more requirements. Docker and Docker Compose must be installed, and at least one MCP server must be running and reachable from the host at the addresses you will list under `routes` in the proxy configuration. A minimal sample server can stand in for testing if you have none yet. MCP tunnels on Claude Platform are in research preview.